**Questions and answers: finding, installing and removing connectors in Claude**

Connectors are the links that let Claude reach the tools where your work is kept. Web connectors reach cloud services, and desktop extensions run locally on your computer.

*Where can I browse connectors without leaving Claude?*
There are two entry points. One is Customize > Connectors in the left sidebar. The other is the + button in the lower left of the chat window, followed by Connectors.

*How do I add a desktop extension?*
Start by downloading and installing the Claude Desktop app. Open it, navigate to Settings > Extensions, browse what is available and click Install on the extension you want. An extension may have further setup steps of its own, which you follow to finish.

*What technology is underneath?*
Connectors are powered by MCP, the Model Context Protocol. It is often pictured as USB-C for AI, a universal standard through which Claude connects to many applications using a single, consistent interface.

*Can developers make connectors for their own tools?*
Yes. MCP is an open standard, so developers can build connectors for any tool, and those connectors work with Claude. Install connectors only from trusted sources.

*How do I take access away?*
You can revoke it whenever you choose. Either disconnect the service in Customize > Connectors, or go to the third-party service and remove the access in its security settings.